Programmatic tool calling lets Claude call tools from within code execution, the Claude API's sandbox for running code. Its purpose is to reduce latency and token usage in workflows that involve multiple tools. Anthropic launched programmatic tool calling in beta on November 24, 2025, and it became available with no beta header required on February 17, 2026.